**How to put a Claude Managed Agent on a schedule and hear back from it**

In Claude Managed Agents, recurring work is built in. A scheduled deployment starts a new session, one running instance of the agent, each time its cron schedule fires.

1. **Open the right docs page.** Use `/managed-agents/scheduled-deployments`. The author of cma-primitives.md in the anthropics/launch-your-agent repository tried `/deployments` first, got a 404, and was misled on a first pass.

2. **Create the deployment.** One call to `POST /v1/deployments` sets `name`, `agent`, `environment_id`, `initial_events` and `schedule`. The initial events need at least one `user.message` or `user.define_outcome` to start each run's work. This example schedule fires at 09:00 UTC on Mondays:

```json
{"type": "cron", "expression": "0 9 * * 1", "timezone": "UTC"}
```

3. **Fire it by hand first.** The design notes for the launch-your-agent skill advise a manual `run`, which tests the deployment instantly, before trusting the cron:

```
POST /v1/deployments/:id/run
```

4. **Use webhooks instead of watching.** For a deployment that nobody is monitoring, webhooks are an alternative to polling or streaming. They report lifecycle events for deployments and deployment runs, and also for sessions, agents, environments, vaults and memory stores. The reference is `/managed-agents/webhooks`.

5. **Check the event names.** Some webhook names differ from those on the event stream, with `session.status_idled` as one example. A `session.budget_reached` webhook event also exists.

The same design notes treat this step as the moment that shows the agent is a worker rather than a chat, and say the skill's roughly 60-minute flow can end with the founder's agent live on a recurring schedule.